A board game café runs a Claude-powered rules assistant backed by a reference file. After sorting the leftover eval failures, the developer counts twelve games, each responsible for one or two wrong answers, and the file mentions none of them. She had planned to add one game per round.

The hill-climbing workflow for Claude apps (`/claude-api hillclimb`) handles this case with a breadth pass: a one-shot round that drafts minimal coverage for every uncovered dimension in parallel and applies all of it at once. Here that means a short entry for each of the twelve games, written side by side and shipped in a single round before the eval is run again.

Two conditions make it fit. Categorization shows about a dozen dimensions, each contributing two or fewer failures, and none has coverage in the artifact being tuned. Content that exists but goes unreached calls for reorganizing instead.